Devin built a plant-care chat app on the Claude API. Every message so far has passed `content` as a plain string. Users now want to attach a photo of a wilting leaf, and Devin can't see where a photo would fit in a string.

It doesn't fit there. When `content` is a single string, the API reads it as text. The field also accepts a list of content blocks, and that form carries files. To add an image or a PDF, Devin makes `content` a list of two blocks, one for the file and one for the text. In Python, where `photo_url` is a public https:// address:

```python
content = [
    {"type": "image", "source": {"type": "url", "url": photo_url}},
    {"type": "text", "text": "What is wrong with this leaf?"},
]
```

Messages without an attachment can stay as single strings.